**A `-32602` error or a vanished frame when testing an MCP App**

JSON-RPC error `-32602` on an MCP App's `tools/call` in version 2 of the MCP Inspector can mean that the call never got to the server. The Inspector rejects it when the tool is missing from the server's list, or when `"app"` is not allowed by the tool's `_meta.ui.visibility`. A frame that disappears with an explanation has begun navigating away from the host-loaded document, which makes the Inspector shut the relay and remove it. Both behaviors come from the MCP App sandbox, whose policy derives from the app's approved Content Security Policy (CSP) grants.